Shell startup files and `~/.config/git/` became protected by a prompt in Claude Code 2.1.160. Before writing to them, Claude Code now asks the user. The startup files named in the change are:

```
.zshenv
.zlogin
.bash_login
```

The reason given for the prompt is that writes to these locations could otherwise lead to unintended command execution.